Youth soccer coaches enter match notes into a league app, which writes a recap for parents. To make each recap lead with the result, the developer put the words "Final score:" in the model's mouth, adding them as a partial assistant message at the end of the conversation for the model to continue. With Claude Haiku 5.5, those requests come back as errors.

The technique is called assistant message prefill, and Claude Haiku 5.5 does not accept it. This is one of the breaking changes from Claude Haiku 4.5. The rule for the newer model is that `messages` must end with a user turn.

The developer deletes the trailing assistant entry so that the coach's notes come last. The wish for a particular opening moves into that user turn as a plain instruction, such as "Begin the recap with the final score."